# Briefing for operators: what a campaign review and budget recommendation contain

**Subject.** The merchant agent in anthropics/commerce-agents has a marketing-campaigns skill that governs how Claude reports on campaigns and recommends budget changes. An operator, the staff member working with the agent, can check a review against the points below.

**Figures.** A campaign's spend, revenue, return and status are taken from the `get_campaign_performance` tool, fetched within the same conversation. The review displays them with `present_metrics`.

**Verdicts.** Results are read against the goal you stated. If you have not stated one, the skill has Claude ask what the campaign was for before any judgment of good or bad.

**Coverage.** The review extends to the campaigns that `get_campaign_performance` returned. A send missing from those results is described as not visible to this flow.

**Comparisons.** Acquisition campaigns and retention sends are not placed in one ranking on a single number. They are reported next to each other, each accompanied by the measurable it is judged on.

**Budget total.** Unless you say otherwise, the total is treated as fixed. As a result, a recommendation to give one campaign more also identifies the campaign that gets less. If you intend the total to grow, you need to say so.

**Grounds for reallocating.** A proposed shift in budget has to rest on a measured difference in return between campaigns, and the skill tells Claude to word it as an expectation.